Late on a Friday, Wei is building the configuration file for his engineering team's Office assistant. His first attempt stops dead. His second finishes but prints a caution about one of his values. He wants to know which result he should worry about.

Wei is running `build-manifest.mjs`, the script in Anthropic's `claude-for-msft-365-install` plugin that writes the Claude Office add-in manifest from `key=value` arguments. The script treats names and values differently. Key names are validated, and an unknown key fails hard, which is what a misspelling of `gcp_region` would cause. Values only get shape hints: when one looks unusual, the script warns and keeps going.

The looser check on values is deliberate, since an organization's infrastructure may look different from what the script expects. Wei has to fix the key name before the script will run. The warning did not block his manifest.